**k12-teacher-skills CLA: does it cover only what I submit now? And what does Anthropic promise back?**

It covers more than a single submission. By accepting the Individual Contributor License Agreement (CLA) v2.2 for Anthropic's k12-teacher-skills project, you agree to its terms for your Contributions, "present and future," that you submit to Anthropic, PBC. In return, Anthropic commits not to use your Contributions in a way that is contrary to the public benefit, or in a way that is inconsistent with its bylaws. The bylaws that count are the ones in effect at the time of the Contribution.